# Keeping Score: Counting Full Passes in a Claude API Latency Search

A measured latency search weighs many speed changes for a Claude API workload on an eval. A *pass* runs several configurations (combinations of model, effort and thinking) over the same tasks, interleaved, always with the baseline, meaning the current setup. A *full pass* covers the whole eval apart from any tasks set aside. The search picks two results: the fastest eligible setup at no more than today's cost, and the fastest within the cost limit. Each result needs three full passes, and so does the baseline.

Here is an illustrative tally for one result, called R:

| Full pass | What ran | R's total |
|---|---|---|
| A | R, R minus each kept change, R plus each left-out change, baseline | 1 |
| B | The same set again | 2 |
| C (final re-run) | R, two of its ties, the other result, baseline | 3 |

Passes A and B count because removal tests share their passes with the result they examine, and such a pass is credited to every configuration in it. Those passes also switch on, once each, the changes left out of the combinations or not yet tried on the eval. Had an addition helped, it would have joined the result and the check would have been repeated one time on the new version.

Pass C is fresh, includes no more than two ties per result, and uses the set-aside tasks when there are any. Its numbers are the ones reported. If R had missed the quality bar in C, or broken the limit on the second wait (a wait other than the one being optimized), the next tied or eligible configuration would replace R and get its own re-run.

A result that falls short of three passes is reported as *provisional*. Any other configuration left at one pass is marked *indicative*.